**I thought the SDK would fall back to my Default Workspace on Claude Models on Google Cloud (Anthropic managed), but it raises an error when I leave the workspace out. What am I missing?**

The beta SDK client expects an ID. When none is passed, it reads `ANTHROPIC_GOOGLE_CLOUD_WORKSPACE_ID`, and if that is unset, it raises an error for routes that need a workspace, unless you have set the base URL. Find the ID in the Claude Console under **Settings > Workspaces**, then export it:

```bash
export ANTHROPIC_GOOGLE_CLOUD_WORKSPACE_ID="wrkspc_01AbCdEf23GhIj"
```

The base URL has its own variable, `ANTHROPIC_GOOGLE_CLOUD_BASE_URL`. Left unset, the URL is derived from your project, location and workspace ID. Routes under `/v1/organizations/`, `/v1/user_profiles` and `/v1/compliance/` need no workspace ID.